**If two model IDs both support Claude's advisor tool, will they work together?**

*We have `claude-haiku-4-5-20251001` and `claude-opus-4-7` in production and would rather not migrate yet.*

Both IDs are supported, but support alone doesn't settle the combination. The executor (the model doing the task) and the advisor (the model that it consults) must form a valid pair, so confirm that your specific pairing is valid before building on it.

The advisor tool (beta) supports models from the Fable, Mythos, Opus, Sonnet and Haiku families. Its supported 4.x models are:

* `claude-opus-4-8`
* `claude-opus-4-7`
* `claude-opus-4-6`
* `claude-sonnet-4-6`
* `claude-haiku-4-5-20251001`

Other supported IDs include `claude-fable-5-2`, `claude-mythos-5-2`, `claude-opus-5-6`, `claude-sonnet-5-6` and `claude-haiku-5-5`.